Monday morning, the on-call engineer at a logistics company opens his laptop to a long stream of alerts from several systems. Most of them need nothing from him, but he has to read them all to find the few that do.

One topic of Anthropic's on-demand webinar "Claude Code for Data Engineering" fits this problem: how to design a Claude-powered triage workflow, meaning a process for sorting what comes in and deciding what needs attention. The workflow that the webinar teaches aggregates operational signals, filters out noise and makes the action items clear. For this engineer, that means the signals are gathered together and what he needs to act on is spelled out. The session, on claude.com, draws on how Anthropic's data engineering team hands much of its reactive work to Claude.